# Briefing: Security-Related Changes in Claude Code 2.1.229 to 2.1.233

**Sandbox binaries.** Claude Code 2.1.232 limited where `sandbox.ripgrep` is honored to user settings, managed settings and `--settings`. Project settings lost the ability to override the sandbox's ripgrep binary. The managed settings approval dialog also began requiring approval for server-managed overrides of `sandbox.bwrapPath`, `sandbox.socatPath` and `sandbox.ripgrep`.

**Network lists and git commands.** In 2.1.229, IPv6 literals in the sandbox's network domain lists became bracketed, as in `[::1]:443`. Ambiguous spellings are enforced fail-closed, and `/doctor` flags them. That release also stopped `/commit-push-pr` from auto-approving git or gh commands that carry dangerous flags such as `--force`, `--amend` and `--no-verify`.

**GitLab secrets.** Redaction in 2.1.232 was extended to tokens prefixed `glrt-`, `gloas-`, `glptt-`, `glagent-`, `glimt-`, `glsoat-`, `glcbt-`, `glft-` and `glffct-`, with full redaction of routable `glpat-`/`gldt-` tokens. The `glab` CLI's config store gained the sandbox and credential-path protection given to `gh`.

**Gateway configuration.** Bad values began failing at boot in 2.1.232. Empty entries in `managed.policies[].match.groups` or `admin.admin_groups`, and `email_domain` values that are empty or contain `@`, whitespace or commas, had previously matched no one silently or granted admin access. The `desktop:` overlay grew from 11 hand-listed keys to every released Desktop setting. It is validated at boot against Desktop's own schema, and an unknown or invalid key fails boot.

**One change that was withdrawn.** Version 2.1.232 permission-checked Bash input redirections (`< file`) like their argument spellings on all platforms. Version 2.1.233 reverted this, and its changelog entry said that a narrower version would return in a later release.